At the end of each quarter, a financial-reporting tool files away the formatting rules its agent used. The developer wrote a three-step routine: read the file, write a copy in the archive folder, and delete the original.

In a Claude Managed Agents memory store (public beta), a persistent collection of text files called memories, one call does the move. Passing a new `path` to `memories.update` renames the memory, which is identified by its `mem_...` ID. In the Python SDK:

```python
client.beta.memory_stores.memories.update(
    mem.id,
    memory_store_id=store.id,
    path="/archive/2026_q1_formatting.md",  # rename
)
```

The destination has to be free. Renaming onto an occupied path returns `409` with `memory_path_conflict_error`, the same error that `memories.create` returns for a path already in use. If a different memory already sits at `/archive/2026_q1_formatting.md`, the archiving job needs another file name.